**Separating Claude's traffic from everything else**

A site reliability engineer feeds dozens of internal services into one telemetry pipeline. She wants to route only the records from Claude in Excel, Word, PowerPoint and Outlook to their own index, and to see whether an odd behavior began with a new build.

Office agents attach three resource attributes to every span (a recorded operation) sent to a custom OpenTelemetry collector. This export is available to Claude Enterprise organizations and to direct provider deployments on Amazon Bedrock, Google Vertex AI or a gateway.

| Attribute | Value |
| --- | --- |
| `service.name` | fixed: `office-agent` |
| `service.version` | fixed: `1.0.0` |
| `git.sha` | build commit identifier |

Her routing rule matches `service.name` equal to `office-agent`. Since `service.version` is the fixed value `1.0.0`, it can't distinguish one build from another. She groups by `git.sha` for that comparison.